A developer at a brokerage opens the main file of Anthropic's initiating-coverage skill to review how financial models get built, and she cannot find the detailed steps she expected.

They live in separate files. The skill, in the equity-research plugin of the financial-services GitHub repository, produces equity research initiation reports in five tasks, and it keeps each task's detailed instructions in its own reference file in order to keep the skill lean:

```
references/task1-company-research.md
references/task2-financial-modeling.md
references/task3-valuation.md
references/task4-chart-generation.md
references/task5-report-assembly.md
```

These cover the company research workflow, the financial modeling workflow, valuation methodology, the chart generation workflow and the report writing workflow, in that order. The file she wants is references/task2-financial-modeling.md. Claude is told to read the matching file at the start of a task for step-by-step instructions.